The number 1,568 appears twice in the image limits of Claude Haiku 4.5: as the longest edge in pixels and as the most visual tokens (28×28-pixel patches) per image. Claude Opus 5.6 instead allows 2,576 px and 4,784 visual tokens. Choosing the model is all it takes to get the larger pair, with neither a beta header nor a client opt-in involved. The larger limits define the high-resolution tier, for Claude 4.7 and later models, and the smaller ones define the standard tier, for all the rest.